`inference_data_privacy.safeguards_storage` states where the data that Anthropic's safeguards systems retain for a Workspace goes. It is part of the `BetaWorkspace` object from the Claude API's beta Create Workspace endpoint, returned when `efs-2026-10-01` is in the `anthropic-beta` header. The type `external` sends the data to the organization's External Storage named by `external_storage_id`. The type `internal` means no External Storage, so the data goes to Anthropic's storage or, on a cloud provider's platform, to that provider's storage. A recent change may not have taken effect yet.

```json
{ "safeguards_storage": { "type": "internal" } }
```